A technology lead at an advisory firm is writing a one-page cheat sheet for staff. Advisors keep asking him what they should type when they want Claude to help prepare a pitch document for someone who might become a client.

He can copy the wording from the investment-proposal skill in Anthropic's anthropics/financial-services repository, part of the meeting-prep-agent plugin. The description at the top of its SKILL.md file lists five trigger phrases:

```
Triggers on "investment proposal", "prospect presentation", "pitch new client", "proposal for [client]", or "new client presentation".
```

In "proposal for [client]", the bracket stands for the client's name, so an advisor might write "proposal for the Okafor household". The same description says to use the skill when pitching new clients or presenting a new investment strategy, which tells staff when these phrases apply.